`Error: Cask 'claude-code' is unavailable: No Cask with this name exists` is what Homebrew reports when your local copy of its cask index is older than the publication of the Claude Code cask. Refreshing the index and retrying the install resolves it:

```bash
brew update
brew install --cask claude-code
```

A stale index is also the usual cause when Homebrew installs an older version of Claude Code than you expected.